**`claude_for_apple_watch_enabled`**

An entry with the type `claude_for_apple_watch_enabled` shows that the setting turning Claude for Apple Watch on or off for the organization was changed. It belongs to the `updates` array of a `ClaudeOrganizationSettingsUpdated` activity, returned by Anthropic's Compliance API at `GET /v1/compliance/activities`. Its `current_value` and `previous_value` fields are optional, and each holds a boolean or null.

```json
{
  "type": "claude_for_apple_watch_enabled",
  "current_value": true,
  "previous_value": false
}
```